**Test plan: proving what a deny policy blocks for memory stores and webhooks**

These tests target Claude Platform on AWS. The test role is allowed all `aws-external-anthropic` IAM actions, and each round adds an explicit deny on top.

**Round A denies `Create*` and `Delete*`.**

| Call | Action | Expected |
| --- | --- | --- |
| `POST /v1/memory_stores` | `CreateMemoryStore` | denied |
| `POST /v1/memory_stores/{id}/memories` | `UpdateMemoryStore` | allowed |
| `DELETE /v1/memory_stores/{id}/memories/{id}` | `UpdateMemoryStore` | allowed |
| `POST /v1/memory_stores/{id}/memory_versions/{id}/redact` | `UpdateMemoryStore` | allowed |
| `DELETE /v1/webhooks/{id}` | `DeleteWebhook` | denied |

**Round B denies `Create*`, `Update*` and `Delete*`.** All five `UpdateMemoryStore` routes are now denied, including `POST /v1/memory_stores/{id}` and the memory update at `POST /v1/memory_stores/{id}/memories/{id}`. `CreateWebhook`, `UpdateWebhook` and `DeleteWebhook` are denied. `POST /v1/webhooks/{id}/regenerate_signing_secret` is still allowed, because `RotateWebhookSecret` matches none of the three patterns. `ArchiveMemoryStore` is still allowed too.

**Round C denies eight actions by name.**

```text
CreateMemoryStore UpdateMemoryStore ArchiveMemoryStore DeleteMemoryStore
CreateWebhook UpdateWebhook DeleteWebhook RotateWebhookSecret
```

Expect every write route under `/v1/memory_stores` and `/v1/webhooks` to be denied, while `GetWebhook` and `ListWebhooks` reads continue to be allowed.

**Extra case for round C.** The role still holds `CreateSession`. Have it attach a memory store to a session without changing the access level, which defaults to `read_write`. The attachment is allowed, and the session's agent can write to the store. Record this as expected platform behavior: the four memory store denies cover the direct routes and leave the session path open.